All the Claude calls in a test-suite generator go through Converse on Amazon Bedrock (bedrock-runtime). When Claude Opus 5 writes tests for a big repository, the output hits its length limit partway through a file, and the developer reruns the whole job.

Resumable Messages, a beta feature, would remove the rerun. The API can pause a long turn and hand back a resumption token, and the client sends the complete blocks back with that token so Claude continues where it stopped. Claude Opus 5 is supported on Amazon Bedrock (bedrock-runtime), but the current call path is not: there, Resumable Messages work through InvokeModel only, not Converse.

The developer therefore moves the long test-writing requests to InvokeModel and enables the beta with the header value `resumption-2026-10-08`. Region matters as well, because the feature is not available in AWS GovCloud, even through InvokeModel.